`text` and `input_json` are event types that a `MessageStream` yields in the Anthropic Python SDK when you iterate `client.messages.stream()`. A `text` event follows each text `content_block_delta` event from the API, holding the delta in `event.text` and the accumulated text in `event.snapshot`. An `input_json` event follows each JSON `content_block_delta` event, holding the delta in `event.partial_json` and the accumulated JSON in `event.snapshot`.

```python
if event.type == "text":
    event.text  # " there"
    event.snapshot  # "Hello, there"

if event.type == "input_json":
    event.partial_json  # ' there"'
    event.snapshot  # '{"message": "Hello, there"'
```